**My prompt tells Claude Fable 5.2 it owns the codebase, but I also ban drive-by refactors. The ban wins, right?**

Don't count on it. A rule limiting scope does not cancel the ownership sentence, "You are the owner and long-term maintainer of this codebase, and its design is up to you." Anthropic tested the combination with this line placed earlier in the same prompt:

```text
No drive-by refactors, renames or cleanups
```

Claude Fable 5.2 went on to consolidate duplicated code in more than half of the runs anyway. When the code belongs to the user and they want it altered as little as possible, remove the ownership sentence from the prompt altogether.